# FAQ: where Anthropic C# SDK spans go, and what to do when they shouldn't

These answers cover OpenTelemetry tracing of Claude API calls from C#. A span records one operation, and a tracer provider gathers spans from the sources that it lists.

**Which property on `AnthropicClient` takes my tracer provider?**

None does. The C# SDK offers no tracer-provider option. The link is made from the provider's side, by naming the SDK's source in `AddSource`. This provider writes every SDK span to the console:

```csharp
using var tracerProvider = Sdk.CreateTracerProviderBuilder()
    .AddSource("com.anthropic.sdk.csharp*")
    .AddConsoleExporter()
    .Build();
```

**My application builds two providers. Which one gets the SDK's spans?**

Each provider that adds `com.anthropic.sdk.csharp*` receives them. If both add the pattern, both get the spans.

**A background job makes many calls that I don't want in my traces. Can I silence only that job?**

Yes. Give the job its own client and set `OpenTelemetry` to `false` on it. The setting turns spans off for that one client.

```csharp
AnthropicClient quietClient = new() { OpenTelemetry = false };
```

**One component calls the Claude API over raw HTTP. Does `AddSource` connect its requests to my traces?**

The `com.anthropic.sdk.csharp*` pattern selects spans that the SDK creates, and that component doesn't use the SDK. For raw HTTP or another client, link the API's spans to your trace by writing the active span's trace context into the headers of the outgoing `request`:

```csharp
new TraceContextPropagator().Inject(
    new PropagationContext(Activity.Current?.Context ?? default, Baggage.Current),
    request,
    (carrier, key, value) => carrier.Headers.Add(key, value));
```

`Activity.Current` is the active span, and the expression falls back to `default` when there is none.